**Q: I want compaction summaries on the Claude API to hang on to claim IDs and decisions. If I pass `instructions`, my note just gets appended to the built-in summary prompt, right?**

It doesn't get appended. The `compact_20260112` edit, which has the API summarize older turns once a conversation passes its token trigger, does accept an `instructions` string for steering what the summary keeps. That string replaces the default summarization prompt completely.

A short note such as "also keep claim IDs" would therefore be the entire summarization prompt, with none of the default wording behind it. Write `instructions` as a complete, standalone description of the summary you want, covering the claim IDs, the decisions and anything else the agent must carry forward. Server-side compaction is called through the beta endpoint with the `compact-2026-01-12` beta.